Priya, an IT lead at an architecture firm, was asked by a partner whether the new desktop assistant "phones home" with what staff type into it. The firm runs Claude Desktop on third-party (3P) mode, where model inference goes through a provider the organization configures. Priya needed a straight answer about what leaves the machine for Anthropic apart from inference.

The Claude Desktop application, in 3P mode as well, sends operational telemetry to Anthropic by default. Operational telemetry means two things: crash reports and product analytics. It contains no prompt content and no response content, so the text staff write and the replies Claude gives are not part of it. Priya could tell the partner that the app does report crashes and product analytics unless someone turns that off, and that those reports do not carry the conversations.